Nobody at a bike-rental company remembers creating a login for the web dashboard of their Claude-powered route planner, yet the operations lead wants to see it today. The planner runs on Claude Platform on AWS, which is Anthropic's platform accessed through an AWS account.

The dashboard is the Claude Console, and access to it is federated through AWS IAM, so the sign-in begins on the AWS side:

1. Assume an IAM role that has the `aws-external-anthropic:AssumeConsole` permission.
2. Open the Claude Platform on AWS page in the AWS Console.
3. Select **Admin** or **Developer**, the two Claude Console roles, and click **Sign in**.

The AWS Console then issues a JWT (a JSON Web Token) and redirects the browser to `platform.claude.com`. The operations lead needs no account made in advance: on first sign-in, the platform provisions her Claude Console user just-in-time.